**Q: Millions or billions on an S&P Global tear sheet? And where do the dollar signs go?**

The `tear-sheet` skill in the S&P Global plugin, from Anthropic's anthropics/financial-services repository, reports currency in USD millions unless the company's revenue exceeds $50B. Above that threshold it uses billions with one decimal. Units are labeled in the column header, such as "Revenue ($M)", and not in individual cells. Table cells therefore hold plain numbers with commas as thousands separators and no dollar signs. In the skill's own example, a revenue cell shows "4,916" and not "$4,916", since the column header carries the unit.